The Canopy build plan (`prompts/canopy/BUILD_PLAN.md` in Anthropic's archived repository anthropics/riv2025-long-horizon-coding-agent-demo) limits the autonomous coding agent's job to building the Canopy project management app. Deploying it falls outside that job. A note attached to the plan's description of the build output reads: "Deployment is handled separately via CI/CD - agent only builds the app". CI/CD here means the continuous integration and delivery pipeline, which takes care of deployment in place of the agent.